**What to gather before automating host rules**

A platform engineer at a hotel booking company is writing two jobs: a weekly report of the hosts Claude may contact, and a tool that changes those rules. She needs to know what access and identifiers to request.

Both jobs use domain entries, the allow and block rules in a Claude Tag Bundle, through the Claude Tag API (beta, Claude Enterprise organizations only). Beyond the general Claude Tag API prerequisites, she needs three things:

- An Enterprise Admin API key in `ANTHROPIC_API_KEY`. The report needs the `read:claude_tag` scope to read, and the tool needs `write:claude_tag` to make changes.
- The Bundle's ID, which starts with `capp_`.
- An attachment of the Bundle to each channel or workspace where its entries should apply.

If the reservations channel should follow the rules, she attaches the Bundle to that channel or its workspace.